**Is it this thread, this channel, or me?**

Sofia edits a magazine and tries to speed up Claude's fact-check notes in a Slack thread by sending `@Claude !fast`. The command turns on fast mode in Claude Tag (Claude working in Slack), giving faster output at a higher cost per token. Claude answers:

```text
Fast mode isn't available for this session.
```

A session is the conversation Claude runs for a thread, so her next step is to run the command in a new thread. If Claude gives the same reply there, fast mode isn't available in that channel.

A freelancer working with her tries the command and sees something else:

```text
Only a workspace member who can use Claude here can change fast mode.
```

That reply concerns who sent the command. The freelancer asks a full member of the workspace who can message Claude in this channel to run it.